**Can a company in Japan get a credit for the consumption tax on Anthropic invoices?**

*We're a young startup and honestly I'm new to all the tax stuff. Anthropic adds 10% to our bill now. Is that money just gone, or can the company do something about it?*

Your company may be able to claim a credit. The 10% is Japanese consumption tax (JCT), which Anthropic applies to invoices for Japanese customers from April 1, 2026. Corporate customers who are subject to consumption tax can receive input tax credits by using the qualified invoices that Anthropic issues. Note the condition: the credit is for corporate customers that are subject to consumption tax. Your tax representative is the person to contact for details.